The REST API of Simple Chat App, the Claude Agent SDK demo in the GitHub repository anthropics/claude-agent-sdk-demos, has five endpoints, all under `/api/chats`:

```
GET    /api/chats
POST   /api/chats
GET    /api/chats/:id
DELETE /api/chats/:id
GET    /api/chats/:id/messages
```

In order, they list all chats, create a new chat, get the details of one chat, delete a chat, and get a chat's messages. The backend that serves them is an Express server, which runs on http://localhost:3001.